Access to 19,000 vetted packages is one of the features claimed on the Claude marketplace listing of an AI coding agent. The listing pairs that figure with a description of one app in which a user writes code alongside an agent, runs notebooks and handles conda environments. That agent is Kilo by Anaconda, which is listed as powered by Claude.